Claude Tag, which brings Claude into a team's Slack workspace, involves three areas of practice when it is used across an organization. The first is setting up where Claude Tag has context. The second is writing a task that goes well. The third is moving from one-off requests to work that Claude Tag runs on its own. Claude Academy covers these areas in a 10-minute tutorial, "Best practices for using Claude Tag."